# Checklist: writing an eval runner on a machine with no JavaScript runtime

The Claude API skill's eval scaffold, `runner-scaffold.mjs`, needs `node` or `bun`. Python-only projects often have neither, and the skill's eval workflow (`/claude-api build-eval`) does not ask anyone to install one. The runner, which is the program that feeds each case to the app and records the grades, is written in the project's own language.

**Before writing anything,** look for a runner that already exists. If the project has one, it stays. The job then is to compare it with the behavior list below and close any gaps before the hillclimb loop (the skill's repeated rounds of new variants) begins.

**Output contract.** The new runner produces what the scaffold would:

- [ ] `results.jsonl` rows
- [ ] one transcript per case and repetition at `traces/<id>_rep<k>.json`
- [ ] `errors.jsonl`
- [ ] variant directories named `baseline` or `v<N>`, such as `v1`
- [ ] fields that match the skill's reference, `shared/evals/report/SCHEMA.md`

**Behavior.** It also keeps the scaffold's properties:

- [ ] `--variant`, `--model` and `--reps` flags
- [ ] filenames that include the repetition, plus resume
- [ ] backoff
- [ ] a wall-clock ceiling per case
- [ ] a failure sidecar
- [ ] a harness-integrity gate

The last item does not go away with the change of language. The gate computes a sha over the runner file and the files named in `_state.json.harness_paths`. On a mismatch the runner refuses to run until the user approves again. That re-approval is personal to the user, exactly as with the scaffold's `--approve-harness` flag, and an AI agent writing the runner never grants it.